**Worked example: what a move from 0.40.0 to 0.44.0 of the Anthropic PHP SDK picks up**

A team running version 0.40.0 of the Anthropic PHP SDK plans to upgrade to 0.44.0. Four releases lie in that range, all from August 2026.

**0.41.0 (2026-08-06)** added support for session budgets, pinned inference location, skills auto-loading from GitHub and the advisor tool. The advisor name was not new, since a beta advisor tool had existed from 0.13.0 (2026-04-09).

**0.42.0 (2026-08-13)** had a single feature. Dream creation gained `output_behavior`, which decides whether a dream produces a new memory store or updates its input store in place. Dreaming itself had been supported since 0.37.0 (2026-07-16), so the team's version already included it.

**0.43.0 (2026-08-20)** declared the Files API and the Skills API generally available. Computer use and browser use toolsets were added, as was tool configuration for Managed Agents toolsets. On the beta side, the release introduced message threads and put `input_transformations` on beta message responses. It also changed a default, moving the SDK to the `user-profiles-2026-08-18` beta.

**0.44.0 (2026-08-26)** exposed the Admin API organization resources under `client.beta.organization`. It added the `thinking-display-updates` beta and `SessionThreadAgentEntry`, the type for a session thread's agent.

The team marks the user profiles default for testing, because it changes without any edit to their code. They also note what lies just past the target. Version 0.45.0 (2026-08-31) made `$client->beta->files` and `$client->beta->skills` return the same shapes as `$client->files` and `$client->skills`, and those beta services stopped sending their dated beta headers.